# The Claude Academy course "Claude on Google Cloud": an overview

"Claude on Google Cloud" is a Claude Academy course about using Claude through Vertex AI, which is part of Google Cloud. The model that the course works with is Claude Haiku 4.5.

The course is divided into eight topic modules, listed in this order:

1. Accessing Claude with the API
2. Prompt evaluation
3. Prompt engineering techniques
4. Tool use with Claude
5. Retrieval Augmented Generation
6. Features of Claude
7. Model Context Protocol
8. Agents and workflows

Each of these eight modules closes with a quiz on its own topic. A final assessment quiz follows the last module, which brings the number of quizzes to nine. The course also has a completion badge.

The sixth module, "Features of Claude", shows the pattern of lessons followed by a quiz. Its lessons are "Extended thinking", "Image support", "Citations", "Prompt caching", "Rules of prompt caching" and "Prompt caching in action", so three of the six lessons deal with prompt caching. The module ends with "Quiz on features of Claude", which is labeled quiz 6 of 9 and is listed at 5 minutes. That quiz tells learners to answer its questions for Claude Haiku 4.5, the same model used by the course. The lesson that comes after the quiz is "Introducing MCP", the opening lesson of the Model Context Protocol (MCP) module.